**Reaching internal services from a Claude Code cloud session**

To let a Claude Code cloud session use an internal database, service, or registry while keeping it off the public internet, the session has to run inside your network. To have each session start ready to build, its compilers, SDKs, and internal CLIs can be pre-installed in the runner image, where a runner is the program that executes sessions on your hosts. Both capabilities come from self-hosted environments, which Team and Enterprise organizations can use in public beta once the feature, off by default, is turned on.